Section 5, Original Creation, of the Claude for Legal Individual Contributor License Agreement v2.2 contains two representations by the Contributor. The first is that each Contribution is the Contributor's original creation, and it points to section 7 for submissions on behalf of others. The second is that submissions include complete details of any third-party license or other restriction, including but not limited to related patents and trademarks, of which the Contributor is personally aware and which is associated with any part of the Contributions.